**Where a plugin created with Claude is available**

*I made a plugin in the claude.ai web app. I also work in Claude Code most days. Do I have to build it a second time there?*

No rebuild is required. A plugin you make with **Create with Claude** is stored on your account for the organization you created it in. Because of that, it's available in your chats, in Cowork, and in Claude Code, where it appears as a synced plugin. Keep the organization condition in mind: the plugin belongs to your account in the organization where you made it. It's also worth checking which of the plugin's components work in chat, Cowork, and Claude Code.